**Second attempt failed, setup screen gone**

Sunita is connecting the cloud account behind a wedding-venue booking site to her Anthropic organization. She waited a minute, retried, and got the same failure. Her instinct is to search the web for cloud-specific causes, and she can no longer see the steps that she ran.

In the Verification Portal, where Claude Platform links cloud accounts, the next step is already on screen. When **Try again** doesn't clear "Couldn't verify access", the portal lists likely causes directly under the message, and Sunita should work through those first. Clicking **Back to instructions** shows the setup again so that she can compare it with what she did.

Cloud-specific checks come only if none of the listed causes fits: a resource control policy on AWS, or a Reader role granted another way on Microsoft Azure.